# Comparing Resources for Learning to Prompt Claude

Four resources teach prompt engineering to Claude developers, and each serves a different need.

| Resource | Form | Suited to |
|---|---|---|
| "Prompting best practices" | Claude docs page | All Claude prompting techniques, plus tuning guidance specific to the latest models |
| Best practices for prompt engineering | Blog post | General craft beyond Claude-specific techniques |
| GitHub prompting tutorial | Interactive, example-filled tutorial | Prompt engineering fundamentals |
| Google Sheets prompting tutorial | Interactive spreadsheet | A lighter-weight pass through the tutorial |

"Prompting best practices" is the recommended place to begin. It is the living reference, and a developer who wants model-specific advice for Claude's latest models finds it there.

The blog post lives at claude.com/blog/best-practices-for-prompt-engineering. It complements the docs page by treating prompt engineering as a general skill, going past the techniques particular to Claude.

Interactive learners can start with a tutorial instead. The GitHub one, in the `anthropics/prompt-eng-interactive-tutorial` repository, teaches fundamentals through many examples. One caveat applies: it was written for Claude 3 models. Wherever its advice and "Prompting best practices" disagree, the docs page is the one to follow.

The Google Sheets tutorial is a slimmer version of the prompt engineering tutorial. It suits someone who wants the interactive format with less weight, presented as a spreadsheet.